**If I switch file stores, do existing files move over?**

*I want to point my self-hosted Claude Managed Agents server at a new storage location for the Files API. My plan is to change the config, let the server migrate everything, and then delete the old location. Sound OK?*

Drop the last step, and don't count on a migration. Each file remains in the file store (the bucket or directory holding file contents) where it was first saved, so you should keep the earlier store after switching. What happens next depends on its type: an earlier bucket stays readable while the server has access to it, and files in an earlier directory give a `500` error until you switch back. The Files API on self-hosted servers is in preview.